An indie game developer discovers his source code copied into a stranger's public repository. He wants to be sure his removal request leaves nothing required out.

The takedown skill in the ip-legal plugin of `anthropics/claude-for-legal` lists six elements from 17 U.S.C. §512(c)(3)(A), and says every one must be present in a DMCA takedown notice:

1. A physical or electronic signature of the rights holder or authorized agent.
2. Identification of the copyrighted work: title, description, and registration number if any.
3. Identification of the infringing material with location information: URLs, a description, and how it infringes.
4. Contact information for the complaining party or agent: address, phone, email.
5. A good-faith belief statement.
6. An accuracy and authority statement under penalty of perjury.

In send mode (`/ip-legal:takedown --send`), the skill drafts these in Step 6, numbered or clearly set apart.